Claude Opus 5.5 and Claude Opus 5.6 are priced at exactly double the Sonnet 5 family on the Message Batches API, Claude's asynchronous way of running many Messages requests. The two Opus models cost $2 / MTok for batch input and $10 / MTok for batch output. Claude Sonnet 5, Claude Sonnet 5.5 and Claude Sonnet 5.6 each cost $1 / MTok for batch input and $5 / MTok for batch output. One MTok equals a million tokens.